Passing `--debug` to a command of the Anthropic CLI (`ant`) makes it print each HTTP request and response on stderr. The masking covers a fixed list of request headers only: `Authorization`, `X-Api-Key`, `Cookie` and a few others. Everything outside that list is written in full. That includes request and response bodies, which can hold prompts, uploaded files and vault secrets, every response header, and other request headers such as a token set in `ANTHROPIC_CUSTOM_HEADERS`. Read the output through before you give it to anyone.

```sh
ant models list --format json --debug
```